A pharmacy software vendor has two long-standing arrangements with Anthropic: a signed healthcare agreement and an older no-retention setup. Its developer hopes that a short email to the account team, calling the current organization clear of patient data, will unlock additional safeguards.

The safeguards are Enterprise Frontier Safeguards (EFS), in beta, and that email shouldn't be sent. On Claude Platform, accepting the terms gives EFS access only to organizations that don't process protected health information (PHI). Holding a Business Associate Agreement (BAA) with Anthropic leaves that rule as it is.

For a company with both a BAA and Legacy Zero Data Retention (ZDR), like this vendor, the route is to use EFS in a new organization. The company must not confirm its current organization as free of PHI, whether in the Verification Portal or through its account team.